**Q: New to the Anthropic Rust SDK. How do I see which spend limits my organization has, look at one, and get rid of one?**

All three operations are on the beta resource `client.beta().organization().spend_limits()`. To see the limits, call `list(SpendLimitListParams)`, which sends `GET /v1/organizations/spend_limits` and returns `Page<BetaSpendLimit>`. To look at one, call `retrieve(SpendLimitRetrieveParams)`, which sends `GET /v1/organizations/spend_limits/{spend_limit_id}` and returns a single `BetaSpendLimit`. To remove one, call `delete(SpendLimitDeleteParams)`, which sends `DELETE /v1/organizations/spend_limits/{spend_limit_id}` and returns `SpendLimitDeleteResponse` rather than a `BetaSpendLimit`. You get each of these types by awaiting the call.

```rust
// params: SpendLimitListParams
client.beta().organization().spend_limits().list(params).await
```